A nightly job that Marcus looks after sometimes dies on the CI server, and all the log gives him is a number saying the process exited. Each time, he has to rerun the job by hand to find out what went wrong.

The job uses the Claude Agent SDK for TypeScript, whose CLI runs as a child process. In version 0.3.211, process-exit errors were improved to include the CLI's stderr output (its error stream), so a failed child reports its actual cause instead of only an exit code. The fix for Marcus is to upgrade to 0.3.211 or later and make sure that his job logs the whole error it gets. The CI log then holds the CLI's own error output alongside the failure.